`client.Messages.New` is the call at the center of a manual tool loop in the Anthropic Go SDK, meaning a loop in which your own code executes Claude's tool calls. The client comes from `anthropic.NewClient()`, and the history starts as one user message. The call sits inside a `for` loop, and every iteration passes both the history and the tool definitions.

```go
client := anthropic.NewClient()
messages := []anthropic.MessageParam{
    anthropic.NewUserMessage(anthropic.NewTextBlock("What is 2 + 3?")),
}
for {
    resp, err := client.Messages.New(context.Background(), anthropic.MessageNewParams{
        Model:     "claude-opus-5-6",
        MaxTokens: 16000,
        Messages:  messages,
        Tools:     tools, // []anthropic.ToolUnionParam
    })
    if err != nil {
        log.Fatal(err)
    }
    messages = append(messages, resp.ToParam())
    // check resp.StopReason, run tools, append results or break
}
```